**Choosing a value for `model` on Google Cloud**

A request sent through a Google Cloud project can name Claude Haiku 4.5 (`claude-haiku-4-5-20251001`) or Haiku 5.5 (`claude-haiku-5-5`). The Sonnet choices are `claude-sonnet-4-6`, `claude-sonnet-5`, `claude-sonnet-5-5` and `claude-sonnet-5-6`. Opus covers `claude-opus-4-6`, `claude-opus-4-7`, `claude-opus-4-8`, `claude-opus-5`, `claude-opus-5-5` and `claude-opus-5-6`, plus the deprecated Claude Opus 4.5, `claude-opus-4-5-20251101`. Fable comes as `claude-fable-5`, `claude-fable-5-1` and `claude-fable-5-2`. Availability is limited for the three Mythos models, `claude-mythos-5`, `claude-mythos-5-1` and `claude-mythos-5-2`. These 19 IDs make up the model list of Claude Models on Google Cloud (Anthropic managed).